A department head at a university sees a plugin called serena in the weekly usage sheet and asks where it came from. The developer who builds the sheet exported only the short name from Get Plugin Usage, the Claude API endpoint at `GET /v1/organizations/analytics/plugins` (key scope `read:analytics`).

Each row offers two naming fields. `plugin_name` is simply the name of the plugin. `qualified_plugin_name` joins the plugin name and the marketplace name, as in `serena@claude-plugins-official`, where the part after the `@` identifies the marketplace. Adding that column answers the question about origin. The qualified name is null when it isn't known, while `plugin_name` is always a string, so the developer falls back to `plugin_name` for rows that lack the longer form.